In a `count_tokens` request to the Claude API, thinking that belongs to the current assistant turn is part of the `input_tokens` result. Thinking is the reasoning Claude records in `thinking` content blocks. The rule for the current turn differs from the rule for previous assistant turns, whose thinking counts on models that keep all prior turns and is stripped, uncounted, on models that keep only the last turn.